People working in SSH sessions in the Claude Desktop Code tab got an integrated terminal pane and inline image previews in the transcript on 2026-06-30, in v1.17377.1. Five days earlier, v1.15962.0 (2026-06-25) had given those sessions a way to jump to an editor from the sidebar, titlebar, plan panel, file tree or file panel, through actions such as "Open in Cursor" and "Open in VS Code".